**`platformOverrides` in `managedMcpServers` (Claude Desktop, third-party deployments)**

`platformOverrides` lets one configuration give an MCP server a different command, arguments, environment or helper on Windows, macOS and Linux. Claude Desktop v4.29.0 (2026-10-27) added it for third-party deployments, on local, remote and web search `managedMcpServers` entries. Mistakes are not contained to one operating system: an invalid value under any one of the platforms drops the server on every device.